**ResultMessage in a dynamic workflow run**

`ResultMessage` appears more than once when a Python Agent SDK `query()` launches a Claude Code dynamic workflow (an orchestration script run in the background). Launching the workflow counts as one turn and its completion counts as another, and the stream yields a `ResultMessage` per turn. The final result is in the last one, so code should overwrite its stored value each time. This applies with `claude-agent-sdk` 0.2.90 or later, the versions that support workflows.

```python
result = None
async for msg in query(prompt=prompt, options=options):
    if isinstance(msg, ResultMessage):
        result = msg.result  # keep the latest
```